"Can't we just redeploy the latest template over the old bucket?" asks an engineer at a car-wash booking service. The bucket's IAM roles include `anthropic-efs-ingest`, and the team now wants transcripts delivered there too.

Enterprise Frontier Safeguards (EFS, beta) doesn't support that shortcut. An Amazon S3 bucket whose roles have fixed names can't receive Transcripts and Safety Cases, and you shouldn't use the setup file to update its setup. The route is a replacement:

1. On Claude Platform on AWS, ask your Anthropic account team before doing anything else.
2. Change to a new bucket.
3. Select the new bucket under **Sealed Safety Data storage** and also under **Safety Case and Transcript storage**, then save.

Read the file that the **Connect storage** dialog in the Claude Console provides. If its role names are fixed, leave it unrun and contact your Anthropic account team.